**How to verify that a planned setup supports Claude citations**

Citations make Claude's answers about documents checkable by returning the exact passages behind each claim. Four checks establish whether a planned integration can use the feature and on what terms.

1. **Identify the API.** Citations run through the Messages API. A design in which Claude Managed Agents produces the cited answer fails at this step, because the feature is not available in Managed Agents.

2. **Find your platform in the supported set.** Seven platforms offer citations through the Messages API, all with stable status:
   - Claude API
   - Amazon Bedrock
   - Amazon Bedrock (bedrock-runtime)
   - Claude Platform on AWS
   - Claude Models on Google Cloud (Anthropic managed)
   - Claude Models on Google Cloud (Google managed)
   - Microsoft Foundry

3. **Read paired entries correctly.** Google Cloud appears twice because Claude Models on Google Cloud has one offering managed by Anthropic and another managed by Google. You can use either for cited answers, with any model.

4. **Record the retention status with its caveat.** On `/v1/messages`, citations are eligible for zero data retention, abbreviated ZDR. Eligibility is subject to restrictions for Covered Models, a category of models that Anthropic designates. Keep both halves of that statement together in your notes.

Once the checks pass, turn the feature on by adding a `citations` field with `enabled` set to true to the `document` block in the request. For streamed responses, handle the `citations_delta` delta type inside `content_block_delta` events, where each delta adds one citation to the current text block.